Admin API requests that sign out (in beta) or remove a Claude Enterprise member take a user ID in the path, while an administrator may start with only an email address. A filtered member list bridges the two. In the Python SDK:

```python
import anthropic

client = anthropic.Anthropic()

for user in client.organization.users.list(email="departing@example.com"):
    print(user.id, user.email, user.role)
```

Printing the email and role beside the ID helps with a necessary check. Because variants of one address are accepted as matches, confirm the person's identity before signing them out.